**Q: After calling `endChat` in the Zoom Contact Center SDK, is everything cleaned up?**

No. Ending and releasing are separate operations. The Contact Center runbook in the partner-built Zoom plugin (Anthropic's knowledge-work-plugins repository) states that an end action is not the same as service release. The end actions that it names are `endChat`, `endVideo` and `endScheduledCallback`, so the point applies equally to chat, video and scheduled callback.

Beyond the end action, you have to apply the platform-specific cleanup. That means calls such as `logout`/`logoff` and the release/uninitialize APIs for the platform you are building on.